With neither `node` nor `bun` installed, a Claude app eval gets a runner in the project's own language, and that runner has to preserve what the Claude API skill's scaffold offered. The list includes backoff, a failure sidecar, a wall-clock ceiling per case, rep-aware filenames with resume, and flags named `--variant`, `--model` and `--reps`. It must also stop whenever a sha of the runner file and `_state.json.harness_paths` no longer matches, waiting for the user's personal re-approval as with the scaffold's `--approve-harness`. That last mechanism is the harness-integrity gate.